**Payment method grouping in ap-processor**

The ap-processor skill in Anthropic's Small Business plugin groups the bills in a proposed payment run by how each vendor gets paid. Its Payment Run reference lists four methods: ACH (an electronic bank transfer), check, card, or vendor portal. The grouping is part of the proposal that Claude puts to the owner, who then executes the payments in their own bank or ledger.